Both the tunnel domain and its wildcard are listed in the certificate that the proxy uses in the quickstart for MCP tunnels, a Claude Platform research preview. With `TUNNEL_DOMAIN` as the environment variable holding that domain, the extension file `data/tls.ext` contains:

```
subjectAltName = DNS:${TUNNEL_DOMAIN},DNS:*.${TUNNEL_DOMAIN}
authorityKeyIdentifier = keyid,issuer
extendedKeyUsage = serverAuth
```

The subject is `CN=${TUNNEL_DOMAIN}`, and the developer's CA grants 90 days of validity. On macOS and Linux, `chmod 644 data/tls.key` is then applied to the RSA 2048 key. The signed output is saved as `data/tls.crt`.